A nurse in Atlanta finishes a night shift and learns that her usual bus is not running. She needs to leave now and wants current prices for a ride home, with a way to weigh the cheaper choices against the faster ones.

According to its marketplace listing, the Uber plugin for Claude lets users check up-to-the-minute fare estimates for on-demand trips, meaning immediate ones, which matches a ride she needs right away. It also lets her compare ride options across Uber products. For that comparison she can view the ETA (estimated time of arrival), pricing ranges and key product features. She supplies the hospital as her pickup and her home as the dropoff, then compares the Uber products by wait and price range.